**Claude Code just showed me "Network request outside of sandbox." If I press Yes, is that permanent? And is it safe?**

That prompt can come up in the Manual permission mode when Bash sandboxing is on and a sandboxed command tries to connect to a host (a website or server) that you haven't allowed. Choosing **Yes** allows that host for the session. To allow a host ahead of time, list it in `sandbox.network.allowedDomains` in `~/.claude/settings.json`.

As for safety, look at the host name before you approve it. A command can send anything it reads to a host you allow, so avoid approving broad hosts such as `github.com`.